**Our backend is webhook-driven. Can a webhook tell me when an async tools session needs a tool run?**

Don't count on it. With async tools in Claude Managed Agents (beta), the agent continues other work while a tool call is open, and the session remains `running` for as long as that work goes on. A webhook for the call might therefore never be sent, and the same is true of the `session.status_idle` event. A client that waits for either signal can leave a call unanswered. Hold an event stream open for the session instead, and treat each tool call's own event, such as `agent.custom_tool_use`, as your trigger to act.